**Once an MCP tool is enabled, the agent can call it unattended, right?**
*I'm planning a nightly job with nobody watching.*

Not with the default settings. In Claude Managed Agents (beta), an `mcp_toolset`, the `tools` entry for a Model Context Protocol server, defaults to the permission policy `always_ask`. That policy requires user approval before each MCP tool call. Enabling a tool and permitting its calls are separate settings: `enabled` makes the tool available, while `permission_policy` (Java and PHP: `permissionPolicy`; C# and Go: `PermissionPolicy`) configures the approval behavior. Plan to either configure the policy or handle the confirmation requests. Amazon Bedrock is the exception here, because its default permission policy differs.